`oauth.mode` set to `hosted`, in a Claude Desktop on 3P `managedMcpServers` entry, selects the option that the in-app configuration window labels "Anthropic-hosted client identity (requires Claude.ai sign-in)". The mode always has to be written out:

```json
"oauth": {
  "mode": "hosted",
  "authorizationServer": ["<issuer>"]
}
```

If the `mode` line is missing, the app reads the object as Bring your own client, where the organization supplies its own OAuth client. That form needs `clientId` beside `authorizationServer`, so the app drops the entry.